Rates at a freight brokerage come from a private carrier table, an in-house margin formula and an internal booking API. The developer adding a Claude-based quoting assistant looks through Anthropic's ready-made tools and finds none that covers any of this.

Custom business logic, internal APIs and proprietary data are what user-defined client tools on the Claude API are for. The developer writes each schema, and the brokerage's application handles both execution and the agentic loop, the cycle of requests that carries tool calls and results:

1. Send the `tools` array and the user message.
2. Receive `stop_reason: "tool_use"` with one or more `tool_use` blocks.
3. Run each tool and format the outputs as `tool_result` blocks.
4. Send the original messages, the assistant's response and a user message with those results.
5. Repeat while `stop_reason` is `"tool_use"`, and handle any other stop reason on exit.